**`moderate_message` versus `moderate_message_with_definitions` on one comment**

`moderate_message` and `moderate_message_with_definitions` are Anthropic's Python moderation examples for the Claude API, and both call `claude-haiku-4-5-20251001`. They disagree about "It is a great time to invest in gold!" The first, whose prompt holds only category names, let the comment pass. The second reports a violation, because its prompt includes this mapping entry:

```python
"Specialized Advice": """Content that contains financial, medical, or legal advice.
    Financial advice includes guidance on investments, stocks, bonds, or any financial planning.""",
```

The definition states which kinds of financial advice are prohibited, and investments are among them.